**Q: How detailed should the input and output parts of an MCP tool's docstring be? One line each?**

Far more detailed, judging by the sample `search_users` docstring in the Python MCP server guide of Anthropic's mcp-builder skill. Under Args, it lists each validated input field with its type and, where they apply, example values, allowed range and default:

```
- query (str): Search string to match against names/emails (e.g., "john", "@example.com", "team:marketing")
- limit (Optional[int]): Maximum results to return, between 1-100 (default: 20)
- offset (Optional[int]): Number of results to skip for pagination (default: 0)
```

Under Returns, it writes out the full JSON schema of a success response, giving the fields types and comments, such as `"total": int,           # Total number of matches found`. It also gives the form of error responses: `"Error: <error message>" or "No users found matching '<query>'"`.